# Walkthrough: one session and the waits that Claude Code 2.1.319 changed

Several changes in Claude Code 2.1.319 concern waiting. This walkthrough follows a developer whose application calls the Claude API and who already has an eval for it.

**First, the application's own delays.** The developer runs a command that was new in this release:

```
/claude-api latency-optimize
```

The command looks for the places where the Claude API code makes people wait, and it tries faster settings against the developer's eval.

**Next, a slow tool call.** Working in the terminal, Claude calls a tool on an MCP server, and the server runs that call as a task. Claude Code 2.1.319 moves the task to the background right away, then tells Claude the result when the task finishes. A developer who wants Claude Code to wait for the task inside the tool call can get that behavior through the `CLAUDE_CODE_DISABLE_MCP_TASK_BACKGROUND` environment variable.

**Then, a dropped browser connection.** The developer checks the application with Claude in Chrome, and the browser disconnects briefly. Claude in Chrome gives the session's own browser up to 6 seconds to come back, and it picks another browser only after that wait.

**Last, a long script result.** A `javascript_tool` call returns 45,000 characters. That is within the 60,000-character ceiling in 2.1.319, so the result stays in the conversation instead of being saved to a file.